MVB Bank's first digital worker, its term for an automation that takes on routine manual work, was a standalone tool for one loan operations process. The team then found that about 80% of the technical work is the same from one process to the next. It rebuilt the document-reading digital worker on Claude so that the worker could be reused, and governed the same way, wherever it runs. Anthropic's case study on MVB Bank records this change.